Part B of the firm-associate path in the `/cold-start-interview` skill, from Anthropic's claude-for-legal litigation-legal plugin, collects the theory of the case. It asks for the story rather than the complaint: the two sentences the lawyer would use to tell a jury why the client wins. Claude captures the user's theory in a paragraph, the other side's theory in a paragraph, the pivot fact (the fact the case turns on), key facts for and against the client, and the legal issue that matters most.